**Q: I run the financial-services plugins in Cowork with my presentation open. Should Claude be using pptx-author there?**

Not if the `mcp__office__powerpoint_*` tools are available, which is the case the skill labels Cowork plugin mode. The pptx-author skill in Anthropic's financial-services repository says to use those tools instead. The reason it gives is that they drive the user's live document with review checkpoints. By contrast, pptx-author describes itself as "the file-producing fallback for headless runs": it writes a .pptx to disk for managed-agent sessions with no open Office app. The presence of the `mcp__office__powerpoint_*` tools is the condition that rules the skill out.